Turning a user's app subscription on or off in the Zoom Marketplace API requires both the user's ID and the app's ID, sent as `PATCH /marketplace/users/{userId}/apps/{appId}/subscription`. Fetching that user's app requests has only the user's ID in its path, through `GET /marketplace/users/{userId}/apps`. In `marketplace-apps.md`, the endpoint inventory of the Zoom plugin for Claude, the operation IDs are `Enable/Disableuserappsubscription` and `getUserAppRequests` respectively.